**Timeline: one customer-managed key, from attachment to revocation**

Follow a production workspace on Claude Platform (the Claude API, set up in the Claude Console) that uses Enterprise Frontier Safeguards (EFS, in beta) as its team adds a customer-managed encryption key. The days and clock times are illustrative.

**Monday morning, before attaching.** The team reads the list of features that a customer-managed key turns off and compares it with what the application uses. This is the only point at which the comparison can change the outcome, because attaching a key to a workspace is permanent.

**Monday noon, attachment.** An administrator attaches the key. The workspace already serves traffic, so the key can need up to a day to take effect.

**Thursday 09:00, a mistake.** During a cleanup, an engineer disables the key, which by now is in effect. Requests still return normally. On Claude Platform, requests can keep succeeding for up to an hour after an effective key is disabled or revoked, so healthy traffic at 09:20 says nothing about the state of the key.

**Thursday, by 10:00.** The hour is a ceiling and not a guaranteed grace period. Once it has run out, requests to the workspace fail, and they go on failing until the team recovers from the key problem. Undoing the attachment isn't a way out.

**A note on the sibling deployment.** The same company also runs EFS on Claude Platform on AWS. There, customer-managed encryption keys are available through AWS KMS, and the customer-owned bucket is in Amazon S3.